A home cook who has chopped vegetables can show them to a device and have Claude evaluate readiness for the next step. As time goes on, the same system tailors recipes to the way that person really cooks. Both capabilities, prep evaluation and personalization, belong to the AI kitchen device from Gambit Robotics described in Anthropic's customer case study.